Knowing where each insight in a report came from is what lets a user confidently use Claude's findings, Anthropic said in its May 1, 2025 announcement. For that purpose, Claude attaches clear citations whenever it draws information from sources, and the citations link straight to the original material. This is how Claude's Research capability, which investigates requests and compiles reports, handles attribution.